A developer maintains a recipe-planning app whose backend was written with the OpenAI SDK. She now points it at Claude through OpenAI SDK compatibility, the layer that lets OpenAI client code call Claude models. For week-long meal plans, she wants Claude to decide for itself when a request deserves extra reasoning, and her first attempt comes back as a 400 error.

The mode she asked for is adaptive thinking, in which Claude determines whether and how much to think. It is selected with a thinking `type` of `"adaptive"`, and OpenAI SDK compatibility rejects that value with a 400 error. Her fix on that endpoint is to stop sending `"adaptive"`.

The value belongs to the `thinking` field of `messages/create` in the Claude API. If she wants to request the mode explicitly, she can make the call there, on a model that accepts it, such as Claude Opus 5.5:

```json
"thinking": {"type": "adaptive"}
```